"Will our company name be buried in these wedding speeches?" asks the founder of a speech-drafting service that is resold under several event planners' brands. His developer calls Claude to produce the toasts, and the founder has heard that generated text carries a mark. He pictures something like a serial number pointing back to his account, and wonders whether each planner's brand would need its own setup.

The mark in question is Anthropic's text watermark, which appears in text generated by supported Claude models on supported platforms. It carries no information about the developer or their organization. The founder's company name isn't encoded in it, and neither are details about the developer who made the request. A toast delivered under any planner's brand holds the same kind of watermark, with nothing about the business behind it.